**Keeping user code out of a scripted status line**

Python runs code from the user's folders unless it is started with `-I`, which matters when a Python script supplies the status line (the organization text above the message box) in Claude Desktop on third-party (3P). Begin such a script like this:

```
#!/usr/bin/python3 -I
```

Any interpreter named after `#!` goes unchecked by Claude Desktop, so it too belongs in a location users can't modify. Scripts with `#!` and compiled executables are the macOS and Linux options for a status line program, while Windows accepts `.exe`, `.ps1`, `.cmd`, and `.bat` files.